**Q: We don't get Claude from Anthropic directly. We use it through another company's platform. I figured Anthropic's Commercial Terms of Service apply anyway, since it's still Claude underneath. Is that right?**

That assumption needs correcting. When you access Claude via a third-party platform or service provider, your use of Claude in those cases is governed by the third-party platform's terms of service. The platform's terms are therefore the ones to read for that usage.

The distinction matters if you were thinking of Anthropic's Data Processing Addendum (DPA). For commercial products such as Claude for Work and the Claude API, Anthropic's DPA is automatically incorporated into its Commercial Terms of Service and is accepted along with them. Use through a third-party platform falls under that platform's terms of service.